**Q: Under zero data retention, is there any Claude Code data that Anthropic might still keep, like how much each developer uses it?**

Usage statistics can be kept, depending on one setting. When metrics logging is enabled in Claude Code, productivity data, of which usage statistics are an example, is exempted from zero data retention (ZDR) and may be retained.

ZDR itself concerns prompts and responses, which aren't stored at rest after the API response is returned. A separate exception applies there regardless of arrangement: Anthropic may retain data where required by law or where its automated trust and safety systems flag it, and the inputs and outputs of a flagged chat or session may be held for up to 2 years.